Errors in claude.ai, setup errors, tunnel client errors and proxy errors are the four groups in which Claude Enterprise MCP tunnel messages are looked up. The place a message came from selects the group. The log of the `mcp-tunnel-setup` Job goes with setup errors. The tunnel client's log, or the output of its `doctor` diagnostic command, goes with tunnel client errors. The proxy's logs, read after `doctor` fails its `local proxy` check, go with proxy errors.